An operations analyst has a written report and a spreadsheet, and her director wants a deck that opens in PowerPoint. She needs to know which files go in and which come out when she makes visuals with Claude.

Anthropic's Claude Design imports from a codebase or from DOCX, PPTX, and XLSX files, so a report in DOCX and a spreadsheet in XLSX both qualify. Finished work exports to PPTX (PowerPoint), PDF, or HTML. It can also be handed off to Claude Code or sent to apps she already uses, and the Help Center covers the available destinations.

She could send a link instead of a file. Every artifact, which includes work made with Claude Design, gets a link that is private by default until she is ready to share.